**We're on a Claude Team plan and want to try Anthropic's Code Review. What has to happen to get it running, and who does it?**

An admin does the setup, and it takes three steps. First, the admin enables Code Review in Claude Code settings. Next comes installing the GitHub App. Finally, the admin selects the repositories that Code Review should cover. Since Code Review left research preview, it has been available to both Claude Team and Claude Enterprise organizations, so your plan qualifies. Admins can also choose a review level for each repository: Quick, Standard (the default) or Deep.